On Tuesday morning, a developer at a furniture retailer planned to work through routine upkeep of the link between Claude and the company's inventory server: note some expiry dates, then confirm that certificates renew. While preparing, he finds the link's token pasted into a public issue thread.

The link is an MCP tunnel in Claude Enterprise, and the token is its connect token, one of the credentials of the tunnel stack that he deployed. A leaked tunnel credential changes the order of work. He responds to the leak first, and expiry tracking and renewal checks wait until afterward.

His tunnel dates from the research preview, which normally means reading "Upgrading from research preview" ahead of expiry and renewal work. That does not postpone the leak response, which comes before anything else on research preview tunnels as well.